`503 registration_pending` is a response from `POST /v1/organizations/plugins/{plugin_id}/versions`, the endpoint that creates a plugin version in the Claude Enterprise Plugins API. It means that the version was stored, but its registration did not complete. This makes it more definite than any other `5xx` from the endpoint, after which the version only might have been stored.